An eval in your project unlocks an additional result from `/claude-api preserved-thinking-migration`, the `claude-api` skill subcommand that finds and fixes edits to the `system` prompt, `tools`, or earlier messages that invalidate Claude API `thinking` blocks. The skill compares two things, scores and token usage, with dropped `thinking` blocks and without them. This comparison depends on the project having an eval.